Calling `Deserialize()` on the result of a non-streaming `WithRawResponse` request turns it into a C# class in the Anthropic C# SDK. `WithRawResponse` is the prefix that exposes the HTTP status, headers and raw body of a Claude API call. For a Messages request, the deserialized type is `Message`, from the namespace `Anthropic.Models.Messages`. The method is awaited:

```csharp
using System;
using Anthropic.Models.Messages;

var response = await client.WithRawResponse.Messages.Create(parameters);
Message deserialized = await response.Deserialize();
Console.WriteLine(deserialized);
```